**Q: I came across something called AlloyDB Omni while browsing Claude plugins. Is that one of the Anthropic verified ones, and what is it actually for?**

Yes, the AlloyDB Omni plugin is marked "Anthropic verified" in the Claude plugin marketplace, where its listing is at claude.com/marketplace/plugins/alloydb-omni. The plugin shares its name with the database it works with. Its listing describes the purpose in one line: "Create, connect, and interact with an AlloyDB Omni database and data." That covers three tasks: creating an AlloyDB Omni database, connecting to one, and working with the database and the data that it holds.